# Briefing: Context as the Limit on Enterprise AI

**Main point.** The 2026 State of AI Agents Report concludes that the biggest barriers to enterprise AI value are not model capabilities or costs. It places them in organizational readiness, especially data accessibility and context aggregation.

**Evidence.** The conclusion rests on Anthropic's 2025 Economic Index, which examined over 3.5 million anonymized Claude conversations. Complex tasks, the Index found, needed disproportionately more context to be executed well. A stable relationship held across tasks: each 1% increase in input context length was associated with a 0.38% increase in output quality and length.

**Who is affected.** Fragmented or siloed data is the warning sign, since the report expects companies in that position to struggle with sophisticated AI use cases. In some organizations the primary bottleneck for adoption may be the costly work of modernizing data and investing to surface contextual information. For this reason the report describes context as the real bottleneck.

**What agents already touch.** In the report's survey, more than half of businesses had AI agents handling complex, multi-step workflows, with employee onboarding and customer service resolution given as examples. Sensitive customer data, proprietary business logic and access to internal systems are often part of these workflows. The report therefore considers trusted, secure AI technology essential for production deployment.

**Implication.** Companies that invest in making internal knowledge accessible to AI systems will, the report argues, be better positioned to capture value from increasingly capable models.